A developer at a small investment newsletter has finished building the chat and the analyst pool, and now wants a report that appears each week without anyone asking for it. Act 6 of the Research Desk workshop, "The standing desk", covers this. The workshop lives in `research-desk` in Anthropic's anthropics/cwc-workshops repository and is built on Claude Managed Agents.

Act 6 has no TODO stubs to fill in. She opens **Deployments → Create weekly memo** in the web console, which creates a scheduled deployment, and then clicks **Run now**.

Deployments is a research-preview surface. The request that the app sends lives in `src/lib/preview.ts`, so that file is the place to look when the step errors. If deployments return 4xx errors, the workshop says to check the request shape there against the current docs.